Picking a Claude Code conversation back up was tied to db support in version 0.2.100: that release made db storage optional, and without db support the two resuming flags are disabled. Both flags had appeared in version 0.2.93, together with a Todo list for keeping Claude organized and on track. They are run as `claude --continue` and `claude --resume`.